**When the Claude Desktop `staggered` channel moves**

The `staggered` channel, Claude Desktop's slower release channel for third-party (3P) deployments, has a target schedule. Anthropic aims to move it every Thursday to the newest `stable` release that has been out for at least a week. That is usually the release the changelog dates to the previous Thursday, so administrators can usually identify the next one a week ahead. The pattern is a guide only: Anthropic may pick a different day or release, for example because of a critical security fix.